**`stream, err :=` fails on `NewStreaming`**

*Out of habit I wrote `stream, err := client.Messages.NewStreaming(...)`. Go complains about the number of values. Doesn't a network call hand back an error?*

This one returns a single value, the stream. In the Claude API Go SDK, `client.Messages.NewStreaming` accepts a context, such as `context.Background()`, and an `anthropic.MessageNewParams`. Drop the `err` from the assignment and read errors from `stream.Err()` after iterating.

```go
stream := client.Messages.NewStreaming(context.Background(), params)
defer stream.Close()
for stream.Next() {
    event := stream.Current()
    _ = event // process it
}
if err := stream.Err(); err != nil {
    log.Fatal(err)
}
```

The error handling you expected still exists; it sits below the loop.